To begin with an empty design or an empty slide deck and then describe to Claude what belongs in it, a Claude for Government user picks a card in Claude Desktop. The blank item appears next to a message box for those instructions. The cards, labeled **Design** and **Slides**, sit under **Make something new** on the page reached by clicking **Artifacts** in the sidebar. If administrators enabled only one of these beta types, only that card shows. Version 6.6395.0 or newer of the app is needed.